Asana, Canva, Carta, Dropbox, monday.com, Smartsheet, Vercel and Webflow were among the first tools able to open inside Claude. Figma, Harvey and Shopify were still building their integrations at that point, according to Anthropic. The starting set was a small group drawn from the Claude directory for the launch of embedded apps, which Anthropic announced on November 10, 2026.